**`content` as a list of blocks**

The `content` field of a user message in the Claude Messages API can be a list of blocks instead of a plain string, and that is the form used to send an image. The list holds an image block, `{"type": "image", "source": {...}}`, and a text block with the question. This Python message, for the `messages` parameter, puts the image first and the text second:

```python
{
    "role": "user",
    "content": [
        {
            "type": "image",
            "source": {
                "type": "url",
                "url": "https://platform.claude.com/docs/images/vision-example.jpg",
            },
        },
        {"type": "text", "text": "What is in the above image?"},
    ],
}
```